**Q: From what moment is our Claude traffic under Enterprise Frontier Safeguards? We kept sending requests while we were setting it up.**

Coverage starts when your configuration takes effect. Enterprise Frontier Safeguards (EFS, in beta) isn't retroactive, so requests you sent before that point, including any sent while setup was still underway, aren't covered by it.

Older data isn't relocated either. Whatever was written before the configuration took effect remains in the place where it was written, and it stays there until it expires. From the effective time onward, EFS covers Messages API requests in the configured workspace regardless of model.